**An assistant is doing a cost pass on my Claude API project. How do I stop the measuring from running up its own bill?**

Require approval before anything calls the model. The baseline run and the validation pass for each cost lever are real API requests and spend real money.

There are two ways to control that. One is per-run approval: you see the expected cost of each run and explicitly agree before it starts. The other is a single measurement budget, approved once, that covers the baseline and all the validation passes.

It also helps to shorten the list up front. A lever whose savings ceiling is a small fraction of the bill, or wouldn't repay the runs needed to validate it, doesn't earn an eval cycle.